To keep things tidy, Anders wants all diagnostics from his Model Context Protocol (MCP) server for a ferry timetable to flow down one channel. Clients already have a `subscriptions/listen` stream, so he plans to route messages from every request there.

Protocol version `2026-07-28` forbids that design. In MCP Logging, the log notification `notifications/message` is request-scoped: it belongs to the request that set the log level through `io.modelcontextprotocol/logLevel` in its `_meta` metadata. The server MUST NOT deliver it on a `subscriptions/listen` stream, or on any stream other than the one carrying the response to that request.

Anders therefore has to send each message on the originating request's own response stream, before the final response. Logging is also deprecated as of `2026-07-28`, and existing implementations SHOULD migrate to `stderr` for stdio transports or to OpenTelemetry for structured observability.